**It's only a throwaway script on my own machine. Fine to type my key into `new Client(apiKey: ...)` while I play with Managed Agents in PHP?**

Skip that, even for local experiments. Local development is exactly where the argument-free constructor of the Anthropic PHP SDK is preferred, and a hardcoded key is the thing to avoid:

```php
use Anthropic\Client;

$client = new Client();
```

It picks up `ANTHROPIC_API_KEY`, `ANTHROPIC_AUTH_TOKEN` or an `ant auth login` profile, so setting a variable or logging in replaces the pasted key. The explicit form, `new Client(apiKey: 'your-api-key')`, exists for the narrower case where your code must inject one specific key.